Besides `error.type`, an error that the Claude API sends during a stream may include an error code, for example `"enforced_spend_limit_reached"` (written as the symbol `:enforced_spend_limit_reached` in Ruby). Handling it means reading the code and comparing. In the latest SDKs, TypeScript exposes it as `errorCode`, C# as `ErrorCode`, Java as `errorCode().orElse(null)`, PHP as `getErrorCode()` and Python as `error_code`:

```python
client = anthropic.Anthropic()

try:
    with client.messages.stream(
        model="claude-opus-5-6",
        max_tokens=1024,
        messages=[{"role": "user", "content": "Hello, Claude"}],
    ) as stream:
        for text in stream.text_stream:
            print(text, end="", flush=True)
except anthropic.APIStatusError as e:
    if e.error_code == "enforced_spend_limit_reached":
        print("\nSpend cap:", e.api_message)
    else:
        raise
```